# Questions from plugin, hook and telemetry maintainers

These answers concern third-party (3P) deployments of Claude Desktop and the changes in v19.39161.1 (2026-12-17).

**Why does my `PostToolUse` hook see no output from a long command?**
In the Code tab, where a hook or plugin reads command results, that release allowed a command to move to the background after a minute. The hook misses the output when this happens. An administrator can stop all background work by setting `CLAUDE_CODE_DISABLE_BACKGROUND_TASKS` to `1` under `env` in Claude Code's managed settings. Two companion settings may be needed. If no managed setting existed before, `parentSettingsBehavior` set to `"merge"` keeps Desktop's policy. On Windows with WSL sessions in use, `disableWslSessions` must be `false` in machine policy.

**I added a plugin to our marketplace list, and now people can't add plugins. What broke?**
Look at `manifestSha256`. If it is set, it has to be updated each time the list changes.

**What else changed for marketplaces whose `source` is `url`?**
The Plugins page started showing every plugin at once. A plugin was downloaded only when someone added it or a policy installed it, and one faulty plugin stopped hiding the others.

**My dashboard shows several `api_request` events for a single request. Is that a duplicate?**
It isn't. Claude Code's OpenTelemetry data changed to give each try an event of its own, and a request's total is those events added together.

**Do higher telemetry totals mean that people used Claude more?**
They don't have to. The data began including every billed reply, even those that were stopped or retried, so totals can climb at the same level of use.